**Q: Our team ran everything out of a shared project in Claude for Government Web. How do we set up the same shared project in Claude Desktop?**

You can't set up the same thing, because Claude Desktop connected to Claude for Government has no shared projects. A team that used one in the web app has to replace it.

Plan around what the web app import copies. The person who created the project can import it, with its instructions and the files that person added. Files that other people added stay behind. Teammates can't import a project that was shared with them, and the files they added to someone else's project don't come over in their own imports either.